**`safeParse` on `structured_output` in the TypeScript Claude Agent SDK**

`FeaturePlan.safeParse(message.structured_output)` validates an agent's structured output against the Zod schema `FeaturePlan` and yields a typed object. Call it only on a message that passes four checks: `type` is `"result"`, `subtype` is `"success"`, `is_error` is false, and `structured_output` is present. The call returns a value, `parsed` below, whose `data` property holds the typed plan when its `success` property is true.

```typescript
import { z } from "zod";
import { query } from "@anthropic-ai/claude-agent-sdk";

const FeaturePlan = z.object({ feature_name: z.string(), summary: z.string() });
const schema = z.toJSONSchema(FeaturePlan, { target: "draft-7" });

try {
  for await (const message of query({
    prompt: "Plan how to add dark mode support to a React app.",
    options: { outputFormat: { type: "json_schema", schema: schema } }
  })) {
    if (message.type === "result" && message.subtype === "success" && !message.is_error && message.structured_output) {
      const parsed = FeaturePlan.safeParse(message.structured_output);
      if (parsed.success) {
        console.log(parsed.data.summary);
      }
    }
  }
} catch (error) {
  console.error(`Session ended with an error: ${error}`);
}
```